# Message Batch results: the earlier of completion or 24 hours

Message Batch results open up for access at one of two moments in Claude's Message Batches API, whichever arrives sooner: all messages in the batch have completed, or 24 hours have gone by. Processing speed is not fixed. It might be slowed down by current demand and by the developer's own request volume, and when that happens more of the batch's requests might expire after 24 hours.